**Finding out why a login was refused**

An on-call engineer for a museum audio-guide app sees only `Authentication failed` in the logs of the job that drafts exhibit scripts with the Claude API. She starts adding debug prints to guess at the cause.

The job signs in through Workload Identity Federation, trading an identity provider's JWT for an Anthropic token under a federation rule. The cause is already written down in the Claude Console's authentication history:

```text
https://platform.claude.com/keys/workload-identity?tab=history
```

The entry for the denied attempt carries its deny reason. A reason of `match_subject_prefix` tells her that the JWT's `sub` claim did not satisfy the rule's `subject_prefix`. A reason of `workspace_id_required` tells her that the rule spans multiple workspaces and the request named none. Requests rejected with `400 invalid_request_error` are not listed there; their response messages state the problem.